`claude_code_key_creator_not_member` and `organization_on_hold` are the two specific error codes listed for the Claude API's beta Delete Environment endpoint. Each comes with HTTP status 400. The code is found in the response body as the value of `error.details.error_code`. Besides these two, the endpoint can return the general HTTP errors that apply to any method of the API.